**Q: Our API key belongs to a separate team workspace. How should my PHP app build the trace link for a Claude Managed Agents session?**

Start from the session's ID, available as `$session->id` on the object returned by `$client->beta->sessions->create()`. For a key in the Default workspace, the trace URL is `https://platform.claude.com/workspaces/default/agents/sessions/{$session->id}`. The word `default` in that path is right only for such keys. Since yours lives in another workspace, that segment has to hold your workspace ID:

```php
echo "Trace: https://platform.claude.com/workspaces/{$workspaceId}/agents/sessions/{$session->id}\n";
```

`$workspaceId` is a variable of your own containing the ID of the workspace that the API key belongs to. Managed Agents is a beta feature.